`tool 'repl' not owned by this runner` is a container log line covered by the debugging runbook for the self-hosted sandbox demos in anthropics/claude-quickstarts. When it appears, the session sits in `running`, and nothing else happens, the agent isn't pinned to the agent toolset. The pin looks like this:

```yaml
tools: [{type: agent_toolset_20260401}]
```

The agent files in a demo's `agents/` directory already include it, but an agent made by hand may not. An agent that has the pin can still log an occasional `repl` line and carry on, which the runbook says is fine.